# Worked example: keeping a ledger of one endpoint's encryption

Anthropic stores organization webhook endpoints (a Claude API beta, header `webhooks-2026-10-07`) in the organization's default workspace. That placement has two effects. An organization with no default workspace gets a `400` from these Admin API requests, and a customer-managed encryption key on that workspace is the key that encrypts endpoint values.

Only `name`, `description`, and the signing secret are eligible. Fields such as `url` are never encrypted with your key. The ledger follows an endpoint called "Storage alerts" that was created before the key took effect.

| Step | `name`, `description` | Signing secret |
| --- | --- | --- |
| 1. Endpoint created | Anthropic's key | Anthropic's key |
| 2. Your key takes effect | Anthropic's key | Anthropic's key |
| 3. Update changes the `url` | Your key | Anthropic's key |
| 4. Secret replaced | Your key | Your key |

**Step 2** changes nothing, because each value stays where it is until a request encrypts it.

**Step 3** is `POST /v1/organizations/webhooks/{webhook_endpoint_id}`. The request didn't touch `name` or `description`, yet any update encrypts both. The new `url` itself stays outside your key.

**Step 4** is `POST /v1/organizations/webhooks/{webhook_endpoint_id}/regenerate_signing_secret`. An update can't move the secret, so finishing the move takes this second request. The old secret stops working at once, so the receiver needs the new one right away.

An endpoint created after step 2 has a shorter ledger: the create request encrypts all three values with your key in one step.